# Troubleshooting Claude Code: missing output and failed connections

These entries cover symptoms explained by Claude Code releases from March 7 to March 13, 2026.

### No debug log was written

Debug logs were no longer written by default as of version 2.1.71 (March 7, 2026). For that reason, the release updated `/debug` to toggle debug logging on in the middle of a session. Run `/debug`, then repeat the action that misbehaved.

### An async hook finished, but no message appeared

Version 2.1.75 (March 13, 2026) suppressed completion messages from async hooks by default. They were still available in two places: a session started with `--verbose`, and transcript mode.

### A hook asked for confirmation and its origin is unclear

Read the permission prompt. The same 2.1.75 release added a display of the hook's source there, naming settings, a plugin, or a skill whenever a hook required confirmation.

### An MCP server supplied by a plugin did not connect separately

Compare it with the servers you configured manually. Beginning in 2.1.71, a plugin-provided MCP server with the same command or URL as a manually configured server was skipped, which avoided a second connection and a second copy of its tools. The `/plugin` menu showed the suppressions.

### OAuth login or a connectivity check failed with an SSL certificate error

Follow the guidance that accompanies the failure. Version 2.1.73 (March 11, 2026) added actionable guidance for this case, addressing corporate proxies and `NODE_EXTRA_CA_CERTS`.